**The portal is open. Is the EFS terms procedure universal from here?**

*I clicked Open Verification Portal and figured there'd be one set of directions for everyone. Does it matter which cloud we're on? And does it matter who does the accepting?*

Both matter. Accepting the terms for Enterprise Frontier Safeguards (EFS) is an admin's task on Claude Platform on AWS and on Claude Models on Google Cloud (Anthropic managed). The two platforms share an entry point, the Claude Console's Grants or Programs page, but each has its own instructions after that. One set is "Accept the terms on Claude Platform on AWS," and the other is "Accept the terms on Claude Models on Google Cloud (Anthropic managed)." The admin follows whichever one matches the platform your company uses.